**Finding steps, measures and dependencies in the playbook**

A team adopting a new practice needs to know what will change, how to begin, which concrete steps to take, what governance to consider, and how to measure success. It also needs to know what the practice depends on. In Claude Academy's AI-native SDLC playbook on the software development lifecycle, every play addresses the first five topics and lists its dependencies under "Prerequisites."